An Admin API key sits ready in the clipboard of a developer at a regional newspaper, who intends to paste it into the tunnel bootstrap for a photo-archive MCP server. He cannot find a flag that takes it.

MCP tunnels on Claude Platform, in research preview, use a different credential. The `setup init` command authenticates through Workload Identity Federation (WIF), which supplies an exchanged access token, and the tunnels endpoints do not accept Admin API keys. The command reads these environment variables:

- `ANTHROPIC_FEDERATION_RULE_ID`
- `ANTHROPIC_ORGANIZATION_ID`
- `ANTHROPIC_WORKSPACE_ID`, which is optional
- exactly one of `ANTHROPIC_IDENTITY_TOKEN_FILE` or `ANTHROPIC_IDENTITY_TOKEN`

The last item is an either-or choice, so the developer sets one of the two identity token variables and leaves the other unset. The access token obtained through federation needs the `workspace:manage_tunnels` scope.